**Three image sources against four document sources**

Images in a deployment's initial user message have three possible sources, one fewer than documents: `base64`, `file` and `url` are present, while the `text` attribute that document sources offer is absent. These three sit under `source`, the single attribute of the block. That block is `image`, reported read-only under `initial_events.user_message.content` by the `anthropic_beta_deployment` data source in the `anthropics/anthropic` Terraform provider.

```text
initial_events
  user_message
    content
      image
        source
          base64
          file
          url
```